A warehouse supervisor spends the end of every shift squinting at phone photos of pallets, tallying boxes by hand and comparing the morning shot with the evening one. Claude's vision capabilities fit this job. You include images in the messages you send to Claude and ask it to analyze them, compare them, count the objects in them, or carry out other visual tasks. Applications range from document analysis to automated assessments.

With Claude on Amazon Bedrock, a developer on the supervisor's team would put each photo into the user message as an image part and add a text part with the question. Counting deserves a careful prompt: asking Claude to number each box one at a time and then verify the total by a second method is a better approach than asking "How many boxes are there?"